A coding agent working on a bakery's Java order-taking bot is unsure of a few method names. It decides to write a small program that prints every member of each class, starts the build, and then checks again and again for output that hasn't arrived.

With the Anthropic Java SDK, such a reflection program is a pitfall. Its first build is slow enough to be backgrounded in many environments, which traps the agent in a polling loop.

The program is also unnecessary. The agent can locate names with `jar tf <anthropic-java-core jar> | grep -i <term>` or with `javap`, write the real code, and compile it. Any wrong member name appears as the compiler error `cannot find symbol`.

For example, `ToolUseBlock` has no `.input()` method, so calling it triggers that error. The working call is `._input().convert(Map.class)`.